**Q: Counting tokens feels like a read operation to me. Can a viewer-level account do it on Claude Models on Google Cloud (Anthropic managed)?**

It can't. Token counting has its own IAM permission, separate from the one for sending messages, and the Viewer role holds neither:

| Route | Permission needed |
| --- | --- |
| `POST /v1/messages` | `messages.create` |
| `POST /v1/messages/count_tokens` | `messages.countTokens` |

Among the predefined roles, only Admin (`roles/claude.admin`) and User (`roles/claude.user`) hold these two permissions. `roles/claude.viewer` contains the `get` and `list` permissions on workspace resources, and `countTokens` is neither verb. A caller with only the Viewer role gets an HTTP 403 error from Google Cloud when it calls the token counting route. Grant `roles/claude.user` on the Google Cloud project to allow both token counting and message sending.